**One customer needs an extra MCP server for a single run. Must I edit my Claude Managed Agents agent and then change it back?**

No, leave the agent alone and override its configuration for that session. Claude Managed Agents added per-session overrides on June 30, 2026. When you create the session, pass `agent` with `type: "agent_with_overrides"`, and supply replacements for what should differ. Five things could be swapped this way: the model, the system prompt, the tools, the MCP servers, and the skills. An override replaces that part of the configuration, so plan the MCP server set you want for the run. The change applied only to that one session, and the agent itself stayed unchanged.